A bookkeeper at a crypto exchange faces a ledger crowded with sub-transactions. She wants rules for grouping them, drawn from the actual data instead of her guesses. The TRES Finance plugin for Claude Code has a skill for this, `tres-rollup-rules`, which discovers rollup rules for sub-transactions from data.

It first aggregates sub-transactions by (wallet, asset, platform, direction), then drills into the filters that discriminate between them. Each candidate rule is validated against real transactions through a companion skill, `tres-rollup-review`, which acts as a gate. She then receives an HTML report and a numbered proposal table, and the skill creates the rules she approves. Those rules are open-ended by default. When she later wants to see or remove rules, the same skill lists and deletes them through the TRES MCP GraphQL API.